**Can't Claude just work out a well-known address?**

*A user asked my `claude-opus-5-6` app to "look at that vendor's pricing page." Only web fetch is in my Messages API `tools`. Surely Claude can guess the URL and fetch it?*

A guess won't work, because Claude cannot fetch URLs that appear only in its own output. When someone names a resource without a link, such as a pricing page, a README, a particular article or a documentation section, the web search tool has to be enabled alongside web fetch. Claude uses search to locate the resource, and URLs from web search results are valid for fetching. If you prefer to leave search off, ask users to include the link, since URLs in user messages can be fetched.